**Planning for 429s when paying for faster output**

A 429 rate-limit response on a premium-speed Claude API request invites a simple reaction: resend at standard speed. That retry may be slower in a second way. Should the two speeds keep separate cached prefixes, the resent request starts with a cold cache. Whether prefixes are shared is one of the things to confirm about fast mode (the `speed` field) in advance. The rest are its rate limiting, the part of the wait that it accelerates, the scope of its price multiplier, and the features that it cannot be used with.